# How to keep Claude Code's Bash environment in step with direnv

direnv sets environment variables per directory in your shell, but Claude's Bash tool does not pick those changes up on its own. Claude Code hooks can write them to `CLAUDE_ENV_FILE`, which Claude Code runs as a script preamble before each Bash command.

**1. Load variables at launch.** `SessionStart` fires when a session begins or resumes. Its counterpart, `SessionEnd`, fires at termination. `Setup` is a different event, meant for one-time preparation in CI or scripts: it fires with `--init-only`, or with `--init` or `--maintenance` in `-p` mode.

**2. Reload on directory changes.** `CwdChanged` fires when the working directory changes, for example when Claude executes `cd`. Adding a working directory mid-session, through `/add-dir` or the SDK `register_repo_root` control request, fires `DirectoryAdded`.

Add both hooks to `~/.claude/settings.json`:

```json
{
  "hooks": {
    "SessionStart": [
      {
        "matcher": "startup|resume|clear|fork",
        "hooks": [
          {
            "type": "command",
            "command": "direnv export bash > \"$CLAUDE_ENV_FILE\""
          }
        ]
      }
    ],
    "CwdChanged": [
      {
        "hooks": [
          {
            "type": "command",
            "command": "direnv export bash > \"$CLAUDE_ENV_FILE\""
          }
        ]
      }
    ]
  }
}
```

**3. Permit direnv.** Run `direnv allow` once in each directory that has an `.envrc`.

**4. Optionally react to particular files.** `FileChanged` fires when a watched file changes on disk, and its `matcher` names the files to watch. With `"matcher": ".envrc|.env"` and the same command, the environment reloads when either file in the working directory changes.